Two nightly jobs at a museum's digital archive use the same Claude API agent, yet one consumes far more tokens than the other. The cheap job renames scans. The costly one prints whole catalog files and often hits failing scripts.

Both jobs use the bash tool, with which Claude requests shell commands and the application returns the results in `tool_result` blocks. The tool's definition is the fixed part: 325 input tokens on Claude 4.7 and later models and Claude Mythos Preview, 244 on Claude 4.6 and earlier models. The variable part is what flows back. Command output on stdout and stderr consumes additional tokens, error messages do too, and so do large file contents.

The costly job is heavy in all three. The archive's developer can truncate long output in the application before returning it, for example by keeping the first 100 lines and noting the total line count.